**Markdown linking rules of the Zoom plugin**

The markdown linking rules in the partner-built Zoom plugin's CONTRIBUTING.md (anthropics/knowledge-work-plugins) are marked as required. Local docs are referenced with real markdown links that use repository-relative paths. Backticks should not be used for a local doc reference if the contributor wants it counted in relationship graphs. Machine-local absolute paths such as `/home/your-user/...` are not to be committed. Every new `.md` file should be linked from at least one parent, index or `SKILL.md` file.